**I'm new to change management and trying out `/change-request` from Anthropic's Operations plugin. Before any planning happens, what questions is it supposed to work through about my change?**

Those questions belong to Assess, the first of four stages (assess, plan, execute, sustain) in the framework that the change-request skill uses. The skill is part of the Operations plugin in the anthropics/knowledge-work-plugins repository, and its Assess stage asks four things:

- What is changing?
- Who is affected?
- How significant is the change? The rating is Low, Medium or High.
- What resistance should we expect?

Expected resistance is therefore considered at the very start, before the Plan stage begins.